**Welcome memo: why our writing service uses Resumable Messages**

Your first tickets will touch the part of our service that produces long manuals through the Claude API, so here is the background.

A customer might request a 20,000-word guide from `claude-opus-5-6`, and the response can run into its length limit halfway through a sentence. Asking again would give the customer a different guide, when what they want is the remainder of the first one. Resumable Messages, a beta feature, lets a single assistant turn stretch over more than one request. The turn pauses, the API returns a resumption token, and a later request carrying that token picks up at the stopping point.

The API can pause a turn and issue a token after any of three stops: the response reaches `max_tokens`, the server timeout arrives, or the response ends with `pause_turn`.

Reach for the feature when one request has too little room for the output, when one request has too little time for the turn, or when long responses break off inside a sentence or a tool call. Don't assume that a token always comes back. The feature is intended for long responses, and a short one might not get a token.

When you change models, stay within the supported set. The Opus models are `claude-opus-5-6`, `claude-opus-5-5`, `claude-opus-5` and `claude-opus-4-8`. The Sonnet models are `claude-sonnet-5-6`, `claude-sonnet-5-5` and `claude-sonnet-5`, and the Haiku model is `claude-haiku-5-5`. Fable is covered by `claude-fable-5-2`, `claude-fable-5-1` and `claude-fable-5`, and Mythos by `claude-mythos-5-2`, `claude-mythos-5-1` and `claude-mythos-5`.